**Decision guide: what goes in the body of proof.md in a math-proof `siege` run**

In the `siege` skill of the math-proof Claude Code plugin, a judge sub-agent keeps a ledger of claims, one of which is the goal. A proved goal may later be raised to a more significant statement. The DRAFT BRIEF settles what `proof.md` presents after the rounds.

**Question 1: Does an earlier proved goal become the main claim?** It does when both conditions hold:

- The newest [GOAL] line is not PROVED, or it is PROVED but lacks certification by two [AUDIT] lines and its written proof fails the judge's own check.
- The ledger holds, in force, a PROVED [GOAL] line for a different claim, one reached and then raised. With several, the most recent is used.

In that case the judge states the proved goal as the theorem and writes its full argument from the result files the ledger names. If the named file is a `.partial.md` file, the text comes from the verify query files that carried it and whose answers certified it. The raised goal follows as an attempted statement, and the Status section distinguishes the two.

**Question 2: Must partial results be written out?** The brief's {PARTIALS} placeholder is empty in the SHORT tail and whenever the final round R is below the ESC_ROUND setting. In the FULL tail with R ≥ ESC_ROUND, because the newest [GOAL] line is not certified, every PROVED result that settles a natural special case, exactly reformulates or reduces the goal (stated as a theorem), or identifies the goal or its open core with a named known statement appears with its proof. The most general comes first, ahead of the statement of what remains open. A referee, the skill reasons, judges an unsettled goal by the reductions and partial results actually established.